**Licenses of poppler-utils and qpdf**

poppler-utils and qpdf both appear in the license list of the PDF skill's advanced reference, the file `skills/pdf/REFERENCE.md` in Anthropic's anthropics/skills repository. That list gives poppler-utils the GPL-2 License, which makes it the only GPL-licensed entry among the eight listed. qpdf, the command-line tool the reference uses to repair corrupted PDFs and split large files, is recorded under the Apache License.